**Who should I ask to check an MCP tunnel's page?**

*I run the cluster for our MCP tunnel, but someone else administers Claude Enterprise. A fix tells me to look at the tunnel's page. Whom do I ask, and what do I tell them to click?*

Ask someone whose role in the Claude Enterprise organization is Owner or Primary Owner. They sign in to claude.ai, go to **Organization settings > Tunnels**, and open the tunnel's page from there. You can send them the direct address, https://claude.ai/admin-settings/tunnels. That page is where statuses such as **Ready** and **Needs certificate** appear, so have them read the status back to you.